Upgrading from Claude Sonnet 5 to Claude Sonnet 5.5 halves the fraction of base input paid for retrieving cached prompt content, from 0.1x to 0.05x. Opus 5.5, Opus 5.6 and Sonnet 5.6 share that 0.05x level. Going from Claude Fable 5 to Fable 5.1 cuts the fraction from 0.1x to 0.025x, a level also used by Fable 5.2, Mythos 5.2 and Mythos 5.1. Every remaining model, Opus 5 among them, stays at 0.1x. This fraction is the cache hit multiplier of prompt caching.